To find out whether a system's timestamps can be safely compared with others, open a single file and check for an offset or a zone suffix. A bare local time with neither cannot be safely compared to anything before someone declares its zone. With a declaration the data source is workable; without one it counts as a blocking gap. The onboarding time interview in the Claude for Manufacturing plugin labels this kind of timestamp "naive."